**`name: scheme://host:port`, the route line**

`name: scheme://host:port` is the shape of a route in a Claude Enterprise MCP tunnel. The whole route fits on one line and maps a name to the internal URL of a server:

```yaml
docs: http://docs-mcp.example.corp:8080
```

The left side may contain lowercase letters, digits, and hyphens. The right side consists of a scheme, a host, and a port, and it ends there, since the internal URL has no path.